# Code review: a Claude Code hook that refuses URL-mode elicitations

The script under review is a bash command hook for Claude Code's `Elicitation` event, which fires when an MCP server requests user input mid-task. Requests come in form mode or in URL mode, the latter used for browser-based authentication. The goal is to refuse URL requests and let forms reach the dialog.

```bash
#!/bin/bash
# Exit 2 if jq can't read the input.
# A missing mode becomes an empty string, so the script leaves the request to the dialog.
MODE=$(jq -er '.mode // ""') || exit 2

if [ "$MODE" = "url" ]; then
  exit 2
fi
```

**Exit code 2 is a valid decline.** The MCP server gets the same `decline` it would get from `"action": "decline"`. Should a later edit print a `hookSpecificOutput` before the exit, Claude Code would ignore it.

**Unreadable input is refused too.** The `|| exit 2` clause declines anything `jq` can't read. A request that has no `mode` is treated differently: it yields an empty string and goes to the dialog.

**The dependency needs attention.** Install `jq` before enabling this hook. On a machine without it, every request the script receives is declined, forms included.

**Swapping in `accept` would not open the link.** For a URL-mode request, an `accept` from a hook skips the dialog, and the URL never opens.

**Other hooks can't undo this one.** If several hooks match the same request, one decline overrides an `accept` or `cancel` returned by another.

**The refusal is silent.** Claude Code shows neither the hook's stderr nor its `reason`, so adding an error message would not tell the user or the server why the request was declined.